**Q: I'm new to plugins. I assumed Pyvar Operational Risk ships a separate skill for each of its functions. Is that how it's packaged?**

No. The Pyvar Operational Risk plugin on the Claude marketplace includes one skill, and its name is `pyvar-operational-risk`. That single skill is the only item under "What's included" on the plugin's listing.

The number 44 counts functions, not skills. As the listing describes it, the `pyvar-operational-risk` skill runs pyvar's 44 operational-risk functions on the live pyvar.com API. A loss distribution approach calculation and an RCSA scoring run, for example, are both reached through the same skill, and both are executed on pyvar's live API.